A quarterly financial analysis may have to apply an identical methodology each time, and a compliance review may have checkpoints that are mandatory. Meeting prep is a different case, with several steps: gathering from multiple sources first, then producing structured documents. The first two are processes where consistency matters, and the third is a multi-step workflow involving tools. Anthropic's December 2025 article on skills and Model Context Protocol (MCP) servers lists both categories among the best fits for skills, the instructions that teach Claude how to carry out a task.